**Q: Who can tell me if the Anthropic programs we already use conflict with Enterprise Frontier Safeguards?**

Take the question to your Anthropic account team or to Anthropic support, and tell them which programs your organizations use. Some Anthropic access programs can't be combined with Enterprise Frontier Safeguards (EFS, in beta), so this check belongs before the application. One case is already settled: EFS can be combined with the Cyber Verification Program. Don't treat a submitted form as proof of compatibility, because the Verification Portal, where companies apply, can accept an application from an organization that can't use what it applies for.